**Q: Our Electron app embeds Zoom meetings through the Meeting SDK. To guard against version drift, what should our regression suite actually cover?**

The Zoom plugin's Electron Meeting SDK troubleshooting guide on version drift (in the anthropics/knowledge-work-plugins repository) makes this the fourth and last step of its control strategy. It advises running regression tests on callbacks and error codes across five areas: join, start, audio, video and share. Each area gets checked in two respects, namely the callbacks your app receives and the error codes it gets back. The guide lists these tests after its three other steps, which are pinning tested Electron and SDK versions, keeping a compatibility matrix in your project docs, and rebuilding and smoke testing on every runtime change.